An interactive fiction studio has Claude write chapters into a save tool, streaming the text as it comes. On long chapters the text sometimes ends mid-sentence, with no closing quote or brace, and the developer suspects the network.

Before blaming the connection, he should look at the stop reason, the value in a Claude Messages API response that says why generation ended. A streamed response can reach the request's `max_tokens` limit partway through a tool parameter, and then the stop reason is `max_tokens` and the accumulated input is cut short.

His code has two options once it sees that value. It can send the request again with a higher `max_tokens`, or it can repair the partial input that it has collected. Under fine-grained tool streaming (`eager_input_streaming` set to `true`), the fragments arrive unvalidated, so he should also guard the parse of the truncated string.